**I'm on a Svelte project and a coworker told me the CKEditor plugin for Claude only really knows React. Should I bother with it?**

Your coworker is mistaken, at least going by the plugin's own listing in the Claude marketplace. That listing says the CKEditor plugin gives guidance for setting up CKEditor 5, the rich-text editor, in vanilla JavaScript with no framework at all and in popular frameworks. It names React, Vue, Angular, Next.js, Nuxt and Svelte, and adds "and more" after that list. Svelte is therefore one of the frameworks named outright, alongside React and the others.